**`url_not_allowed` with the text `no domain is permitted`**

A `url_not_allowed` error that includes `no domain is permitted` appears in a Claude Managed Agents (beta) multiagent session when the combined `allowed_domains` lists for an agent share no domain. Those lists name the only hosts that `web_search` or `web_fetch` may reach, and a host needs coverage from all of them. The tool is not removed from the agent in this situation. It remains available, each call to it fails with this error, and the tool description gives the model the same information.